An automated check for an astronomy Q&A site fails now and then. It sends one question to Claude at two spending levels and asserts that the higher level always reasons more. The developer suspects the values are swapped, but they are not.

The assertion is the problem. Effort, the Claude API setting for how many tokens Claude spends on a response, does not guarantee more thinking on every single run at a higher level. In Anthropic's three-run sweep on Claude Opus 5.5, one `high` run used less thinking than any `medium` run: `high` ranged from 19 to 116 thinking tokens, while `medium` ranged from 77 to 97.

Since runs vary, a single pair of requests is a weak basis for comparison. The developer should collect many real astronomy questions, send each at every `effort` level under test in `output_config`, and compare the averages.